**Decision Guide: Does the D&B Hoovers Connector Fit the Task?**

D&B Hoovers is listed in the Claude marketplace as a connector that puts D&B commercial intelligence inside Claude. These questions help a team compare its needs with what the listing describes.

**Is the team in sales or revenue?** Those are the teams the connector is meant to help, specifically with identifying buying signals, ranking them by priority and acting on them.

**Is the task one of the stated uses?** The listing names seven:

- researching accounts
- identifying decision makers
- analyzing buying signals
- mapping corporate hierarchies
- uncovering industry and competitor insights
- monitoring business changes
- preparing for customer conversations

**Does the work center on companies or on people?** Both are covered among the connector's 24 tools. A team studying businesses will find CompanySearchTool, CompanySummaryTool, CompanyWikiTool, CompanyCompetitorTool and CorporateFamilyTool. A team looking for individuals will find ContactSearchTool and ContactTool. DnBMatchTool and IDSearchTool are in the set as well.

**Does the team need lists, email or reports?** Four tool names point to those areas. ListReadTool and ListWriteTool both carry List in their names, and they are accompanied by EmailGenerationTool and ReportingTool.

A sales or revenue team whose task appears among the seven uses matches the audience and purpose that the D&B Hoovers listing describes.